**Claude Tag routines: where they run and what they can access**

A Claude Tag routine, a job Claude runs on a schedule, is set up in the Slack channel where it should run. The routine works with that channel's connections, such as a monitoring connection to Datadog or PagerDuty. Its permissions match those of a request someone types to `@Claude` in the same channel.